**Will a plain loop over my Claude federation rules stop after the first page? I write TypeScript, my teammate writes PHP.**

Not if you use each SDK's paging iterator. In TypeScript that is `for await`, and in PHP it is `pagingEachItem()`. Both request the next page of Workload Identity Federation results on demand. Python does the same with an ordinary `for`:

```python
client = anthropic.Anthropic()

for rule in client.organization.federation.rules.list():
    print(f"{rule.id}: {rule.name}")
```

The remaining Anthropic SDKs have their own names: Go uses `ListAutoPaging()`, Rust `auto_pager()`, Java `autoPager()`, Ruby `auto_paging_each` and C# `Paginate()`. The `ant` CLI fetches further pages as well. This applies to the service-account, federation-issuer and federation-rule lists in the Admin API.